A private equity associate once received a slide whose columns of figures were really lines of text split by vertical bars. Handing Claude a new template, she also realizes that she never attached the company's logo. The pitch-deck skill in Anthropic's anthropics/financial-services repository has Phase 3 rules for both matters.

Claude is to create tables as actual PowerPoint table objects and never as pipe- or tab-separated text. Arrows and shapes are likewise created as PowerPoint objects. The skill's `xml-reference.md` file supplies the PowerPoint XML patterns for tables, shapes and arrows.

If the task files include a company logo, Claude inserts it. If none is available, the skill has Claude flag the gap to the user with this text:

```
[LOGO NOT PROVIDED - please supply company logo]
```

That flag is her cue to send the missing file.